A knitting-pattern marketplace is writing a display card for its saved assistants, and the card crashes when it tries to trim a summary line that was never filled in. The developer needs to know what blank settings look like when they come back.

Claude Managed Agents (beta, header `managed-agents-2026-04-01`) shows this in its create response. For an agent given only `name`, `model`, `system` and the pre-built toolset, the relevant excerpt is:

```json
{
  "description": null,
  "tools": [
    {
      "type": "agent_toolset_20260401",
      "default_config": {
        "permission_policy": { "type": "always_allow" }
      }
    }
  ],
  "skills": [],
  "mcp_servers": [],
  "multiagent": null,
  "metadata": {},
  "archived_at": null
}
```

Three kinds of empty appear. The card must handle `null` for `description`, `multiagent` and `archived_at`, empty arrays for `skills` and `mcp_servers`, and an empty object for `metadata`. The toolset entry also gains a `default_config` showing `always_allow`, the permission policy that applies unless one is configured.